Twenty-two tool types make up one union in the Claude Messages API. Code execution contributes four versions (20250522, 20250825, 20260120, 20260521), and web fetch contributes four (20250910, 20260209, 20260309, 20260318). The text editor has three (20250124, 20250429, 20250728), as does web search (20250305, 20260209, 20260318). The other eight are the custom `Tool`, `ToolBash20250124`, `BrowserToolset20260801`, `MemoryTool20250818`, `ComputerToolset20260801`, `ToolSearchToolBM25_20251119`, `ToolSearchToolRegex20251119` and `WaitTool20261101`. This union is named `MessageCountTokensTool`.

```
MessageCountTokensTool = Tool or ToolBash20250124 or CodeExecutionTool20250522 or 19 more
```